In a long Claude Code session, you may see the message "Compacting conversation..." even though you asked for nothing of the kind. It means Claude's limited working memory, the context window, was getting close to full. To make room, Claude Code condenses the important details into a summary and drops unnecessary tool call results. Some details from earlier in the session may not survive this step. The behavior is called automatic compaction.